# Previewing Claude Code configuration before running `query()`

To see which merged Claude Code settings apply to a directory, a TypeScript application does not have to start the Claude CLI. The TypeScript Agent SDK can run the CLI's own merge engine and return the result as a `ResolvedSettings` object. Treat that result as a preview, since a live `query()` session may apply something different. The function is `resolveSettings()`, which is alpha and may see API changes before it stabilizes.

```typescript
import { resolveSettings } from "@anthropic-ai/claude-agent-sdk";

const { effective } = await resolveSettings({ cwd: "/path/to/project" });
console.log(effective);
```